The Sequence connector for Claude includes a customer lookup feature, which its marketplace listing calls "Look up customers." With it, Claude can find customers and their aliases in a user's Sequence billing data and pull account details for context. The connector's customer tools include `getCustomer`, `listCustomers` and `listCustomerAliases`.